**In the Claude Agent SDK, my custom tool is called `check_policy`. Do I just put `"check_policy"` in `allowed_tools`?**

Use the full name instead. Custom tool names in `allowed_tools` follow the pattern `mcp__{server_name}__{tool_name}`, with double underscores between the parts. Custom tools are bundled into an in-process MCP server by `create_sdk_mcp_server`, and that server's name forms the middle part. For a server named `expense` holding `check_policy`, the Python options look like this:

```python
from claude_agent_sdk import ClaudeAgentOptions

expense_system_prompt = "You approve or flag expense submissions."

expense_options = ClaudeAgentOptions(
    model="claude-sonnet-5-5",
    system_prompt=expense_system_prompt,
    mcp_servers={"expense": policy_server},
    allowed_tools=["mcp__expense__check_policy"],
)
```

Here `policy_server` is the value returned by `create_sdk_mcp_server(name="expense", tools=[...])`, and the allowed entry is `mcp__expense__check_policy`.